**MCP in Claude Code**

MCP connects Claude to external services and tools in Claude Code. The connection is made through MCP servers. At session start, tool names and server instructions from connected servers load into context, while full JSON schemas stay deferred until Claude needs a specific tool. Tool search is on by default, so idle MCP tools consume minimal context. Run `/mcp` to see each server's connection status, and run `/context all` to see how many tokens each loaded MCP tool uses.